**`CLAUDE_CODE_DISABLE_NONESSENTIAL_TRAFFIC` in Anthropic-hosted cloud sessions**

`CLAUDE_CODE_DISABLE_NONESSENTIAL_TRAFFIC`, when set by a repository, had its reach reduced in Anthropic-hosted cloud sessions by Claude Code 2.1.327 (November 17, 2026). From that release it acted at most as `DISABLE_TELEMETRY` in those sessions. The change was part of a wider one in which Anthropic-hosted cloud sessions began ignoring more of a repository's flag and plugin delivery settings.